**Worked example: a first computer use session on a Max plan**

Priya develops a mobile app and wants Claude to look for UX issues in it using her phone simulator. No connector (a direct integration between Claude and a service) exists for the simulator, so she turns to computer use, the beta feature in Claude Cowork and Claude Code that lets Claude click and type on her screen.

She begins at claude.com/download and updates Claude Desktop, since having the latest version is the first requirement. With the app open, she checks Settings > Capabilities for a Computer use section. Her copy doesn't show one, so she moves to Settings > System, finds the area under This computer, and flips on **Enable computer use**.

Next she opens Claude Code in the desktop app and starts a session. Cowork would also work, as both support the feature. Her request is specific: "Open the phone simulator, go through the sign-up screens of my app, and list any UX issues you find." Before touching the simulator, Claude displays a prompt asking permission to access that app. Priya approves, and the work begins.

Later she wants Claude to gather related comments from Slack. For that she uses the Slack connector, because tasks done through the screen take longer than tasks done through a direct integration.

During one run, the session doesn't behave the way she expected. She presses the in-app feedback button and describes what happened. Anthropic made computer use available early on the grounds that it gets better through real use.